Keeping watch on positions held across several portfolios, and following how performance measures up against benchmarks, is regular work for many financial professionals. Both tasks make up the portfolio management use case of Claude for Financial Services, Anthropic's solution that includes Claude Enterprise. The product supports this work as research and analysis and is not designed to give investment advice.